One vendor is cheaper and the other is faster, and Dmitri, a supply chain student, wants a rule that settles which one wins.

The `supplier-selection` skill in Anthropic's StockPilot workshop (repository anthropics/cwc-workshops) scores each candidate supplier and picks the highest:

```
score = 0.5 × (1 − norm_price) + 0.3 × (1 − norm_lead_time) + 0.2 × reliability
```

Here `norm_price` and `norm_lead_time` are price and lead time scaled across the candidates to [0,1] with 0 best, and `reliability` is on [0,1] with higher better. Suppose Dmitri's cheap, slow vendor has reliability 0.9: it scores 0.5 + 0 + 0.18 = 0.68. The dear, fast vendor at 0.95 scores 0 + 0.3 + 0.19 = 0.49, so the cheap one leads.

Two conditions apply. Supplier-specific overrides are applied after the score is computed, and the score is ignored when the order is flagged expedite.